**Is reviewing results after the fact always fine in a hillclimb run?**

*I've been telling my team that approving each diff only slows things down. Our next target is the reply wording that shoppers read.*

For that target, the recommendation goes the other way. An eval hill-climbing loop on a Claude-powered app applies each round's change by default and lets you review the outcome, but seeing each round's diff for a yes/no before it runs is the recommended mode in three situations:

- The artifact is customer-facing copy.
- It is legal, medical or regulated content.
- It is anything you have said a human must own.

Wording that shoppers read is the first case. The choice is recorded as `approve_each_round` in `_state.json`.